A tutoring app registered its alert receivers first and only later brought its own encryption key to its default workspace. The developer reads each receiver's record, hoping for a flag that says which key protects it, and finds none.

These receivers are organization webhook endpoints, a Claude API beta. No field shows which key protects a value. On an endpoint created before a customer-managed encryption key takes effect, `name`, `description`, and the signing secret each stay under Anthropic's key until a request encrypts them. Moving all of them takes two requests per endpoint, both with the `anthropic-beta: webhooks-2026-10-07` header:

```
POST /v1/organizations/webhooks/{webhook_endpoint_id}
POST /v1/organizations/webhooks/{webhook_endpoint_id}/regenerate_signing_secret
```

The first, any update, moves `name` and `description`. The second replaces the signing secret and encrypts it with the customer's key. The old secret stops working at once, so the developer updates the receiver right away.